**Annotated template: the "inputs" part of an eval plan for a Claude app**

Fill in these fields when planning an eval, the set of inputs, runner and grader used to measure a Claude-powered application. The notes explain what each field decides.

**Field 1: Status of any existing eval.** Choose one.
- *Audit and owner both trust it.* Start from it and reuse its grading.
- *Inputs are sound, grading is unreliable.* Carry the inputs over and build the grading again.
- *Not trusted.* List it as one input source alongside the others.

Note: the first choice needs both approvals. The owner's confidence alone is not enough, and neither is a clean audit.

**Field 2: Handling of restricted production data.** Complete this only if the logs fall under a retention policy or contain personally identifiable information (PII) that cannot be kept in a repo. Apart from having the runner fetch inputs by identifier, there are two choices.
- *Owner-anonymized sample.* The app's owner pulls the sample and anonymizes it personally.
- *Synthetic rewrites.* Each real input is turned into a synthetic one. The identifying content is replaced while the shape and the difficulty stay the same.

Note: for rewrites, record that the owner has seen them. They are shown to the owner before use.

**Field 3: Developer-written examples.** Ask the developer for five to ten, off the top of their head, and enter them here marked "seed".

Note: people recall the cases that struck them, which are often not the cases that occur most. A plan in which this field supplies the entire input set is incomplete and should name what else will fill it out.